Debugging a rejected Claude API call often means comparing what the Go program sent with what the API replied. With the Anthropic Go SDK, both sides can be printed once the error is identified as an `*anthropic.Error`, which happens for non-success status codes. A failure to connect has a different type and won't match. The serialized request comes from `DumpRequest(true)` and the serialized response from `DumpResponse(true)`.

```go
_, err := client.Messages.New(context.TODO(), params) // params is an anthropic.MessageNewParams
if err != nil {
	var apierr *anthropic.Error
	if errors.As(err, &apierr) {
		println(string(apierr.DumpRequest(true)))  // serialized HTTP request
		println(string(apierr.DumpResponse(true))) // serialized HTTP response
	}
}
```